**Correct beta header (`mcp-client-2026-11-21`), `claude-opus-5-6`, an ordinary PNG, and the Claude MCP connector still replaced the image with text. What else should I check?**

Look at the rest of the request and at your account settings. The MCP connector beta in the Messages API can omit images from MCP tools in situations such as these:

- A fallback model had taken over before the tool returned the image.
- The request turns on tool result clearing.
- One of the request's tools or MCP servers is recognized by the API as a health or finance service.
- Your organization or workspace uses customer-managed encryption keys, Access Transparency or zero data retention.

These are cases where images can be left out, and the list isn't exhaustive. The result is a `text` block where the image would be, with the response continuing, so check each block's `type`.